Priya runs the network for a small engineering firm that has chosen the Claude API as the inference provider for Claude Desktop on third-party (3P). The app installs, but nobody gets an answer from the model, and she needs to know which hostname her firewall is dropping.

With the Claude API provider, the host to allow on the perimeter firewall, meaning the corporate network control over what a device can reach, is `api.anthropic.com`. It carries model inference, so conversation content goes there. The same host handles token exchange, renewal, and revocation when users sign in through the browser.

Priya allowlists it by hostname (SNI) for HTTPS on port 443, and she doesn't need path-level rules. If her users sign in through the browser, they also need `platform.claude.com` and the hosts listed for **Sign in with Claude Console**.